The type checker complains about a patch that Mei, a research programmer, wrote for Anthropic's Python SDK. The quick ways out are to loosen every annotation or to silence the checker for the whole file. She asks which shortcut the project tolerates.

Neither fits the typing rules in the `CLAUDE.md` guide of anthropics/anthropic-sdk-python. Contributors use precise types and avoid `Any`, `object`, and `cast(Any, ...)` unless absolutely necessary. To accept anything with a certain shape, they describe that shape with a Protocol. Every TypeVar gets a `bound=` unless it is meant to be fully generic, like `_T`.

Silencing is allowed only narrowly. A suppression names its rule, in the form `# pyright: ignore[reportX]`, and has an obvious reason. File-wide pyright pragmas are not to be added. Mei writes a Protocol for her input and keeps one suppression that names its rule.